Some browser chores run the same way every time, and you can teach one to Claude by demonstrating it yourself. Claude in Chrome, Anthropic's extension for Google Chrome on paid plans, supports this through recording a workflow, after which Claude can repeat the steps it learned. A side panel running as a Claude Cowork session can't record. If yours runs that way, click the three dots in the panel's upper right corner and select "Switch back to classic," because recorded workflows exist only in the classic side panel.